**Limiting a root-level skill to certain files**

A database-migration skill may be kept in the repository root's `.claude/skills/` folder even though it only concerns migration files. Claude Code can tie such a skill to a glob pattern like `**/migrations/**`, so that it loads automatically when Claude works with a matching file. Here the pattern, and not the skill's location in a subdirectory, defines its scope. The glob patterns go in the skill's `paths` frontmatter field.